To have a tax number attached to a new Claude Console organization from the beginning, fill in the address during sign-up and watch for an extra field. That field shows up only for addresses that are eligible for tax purposes, and completing it is optional. Type the number carefully, since a correctly entered value lets the sign-up continue. The field to look for is the one for the tax or VAT ID.